Customer support and document processing are examples of financial services applications that run at high volume and are sensitive to cost. For work of that kind, Anthropic's financial services guide to building autonomous AI agents points to the part of the Claude model family that it credits with lightning-fast responses. Those are the Claude Haiku models, which the guide describes collectively and not by individual version.